One unwritable limiter type is enough to sink an entire Claude workspace rate limit update. The Rate Limits API checks every entry first, answers 400 when it finds an invalid one, and leaves all of the workspace's limits as they were. This can happen when values from a list response are echoed back to Set Workspace Rate Limits, since listings include types that are read-only. The batch group's `enqueued_batch_requests` is such a type. Claude Platform on AWS doesn't allow setting workspace rate limits at all.